**`AADSTS7000218` in Claude Desktop on 3P**

`AADSTS7000218` during a brokered Microsoft Entra sign-in in Claude Desktop on 3P, where the operating system's identity broker handles the sign-in, means that **Allow public client flows** is set to No on the Entra app registration. To fix it, open the app registration and set **Allow public client flows** to **Yes** under **Authentication**.